Hannah looks after her analytics department's automation. One bot identity has an outdated note that she wants rewritten, and another has a note that should be wiped altogether.

Both jobs use the optional `description` body parameter of the Claude API's Update Service Account endpoint, `POST /v1/organizations/service_accounts/{service_account_id}`. The parameter is a string or null with a maximum length of 2000. A string replaces the service account's existing description:

```json
{"description": "Loads the weekly sales report"}
```

Sending `null` clears it, and the field is then stored as an empty string:

```json
{"description": null}
```

Leaving `description` out of the body keeps the current text, which is what Hannah wants on requests that only change the role. She authenticates with an OAuth access token with the `org:admin` scope; an Admin API key is not accepted.